**A renovation estimator loses its consultant**

For tricky quotes, a home renovation estimator lets its main model consult Claude Opus 4.8 through the advisor tool, a beta feature. It also saves the consultant's words to a quote history. With Claude Sonnet 5.6 as the main model, the request returns a 400 error.

Claude Sonnet 5.6 accepts only these advisors:

- Claude Mythos 5.2, 5.1 and 5
- Claude Fable 5.2, 5.1 and 5
- Claude Opus 5.6, 5.5 and 5
- Claude Sonnet 5.6 itself

Any other advisor, including Claude Opus 4.8 and Claude Sonnet 5.5, must be replaced. Claude Opus 5.6 is one valid choice here. The quote history needs rethinking too: the advice comes back encrypted in an `advisor_redacted_result` block, so the estimator's code can't read it.